# How to set a member's spend limit with the Claude Enterprise Admin API

A spend limit caps how much a member can spend in usage credits over a recurring period. Members normally inherit a limit, and a per-user override replaces that inherited value for one person. The Claude Enterprise Admin API is in public beta and available to organizations on Enterprise plans with usage credits enabled.

**1. Get a key with the right scope.** Writing an override needs an Admin API key with `write:spend_limits`, passed in the `x-api-key` header.

**2. Build the body.** It has three fields:

- `scope` (required): `{ "type": "user", "user_id": "user_..." }`.
- `amount` (required): the new limit in minor units, written as a non-negative integer decimal string. `"0"` turns usage credits off for the member, and `null` removes the limit so that spending is unlimited.
- `period` (optional): defaults to `"monthly"`. Other values return 400 "period: not yet supported".

**3. Send the request.**

```bash
curl -X POST "https://api.anthropic.com/v1/organizations/spend_limits" \
  -H "x-api-key: $ANTHROPIC_ADMIN_KEY" \
  -H "content-type: application/json" \
  -d '{"scope": {"type": "user", "user_id": "user_01AbCdEfGh"}, "amount": "75000"}'
```

**4. Read the response.** A successful call returns the SpendLimit object that was written, including its `spl_`-prefixed `id`, `amount`, `currency` and `period`.

**5. Change the limit later with the same call.** The endpoint is an upsert, so posting again for a user who already has an override overwrites it in place.

If the call returns 400, check the inputs. An `amount` that is negative, fractional or not a valid decimal string is rejected. A badly formed user ID produces "scope.user_id: malformed", and an ID for someone outside the organization produces "scope.user_id: not a member of this organization".